**Q: A teammate told me the Files and Skills APIs are still beta-only in the Anthropic TypeScript SDK. Is that right?**

That information is out of date. Version 0.119.0 of the Anthropic TypeScript SDK, released on 2026-08-19, marked both the Files API and the Skills API as generally available (GA). The same release added two toolsets, one for computer use and one for browser use.

Your teammate may be thinking of the beta namespaces `client.beta.files` and `client.beta.skills`. In version 0.122.0 (2026-08-27) they stopped sending the `files-api-2025-04-14` and `skills-2025-10-02` headers and began returning the same shapes as `client.files` and `client.skills`, with `Beta`-prefixed type names.